**Help me choose: leave the editable file in old sessions, or pull it out?**

*Thousands of live Claude chats have `AGENTS.md` in `system` or the first message.*

Each option has a cost.

- **Leave it.** Keep `system` and the opening message as last sent, and append new versions as `tool_use` / `tool_result` pairs. Thinking produced since they last changed survives, but the old text stays where Claude reads it as an instruction. If they changed earlier in the conversation, also send `"drop_block"`, which needs `adaptive` thinking.
- **Move it.** Delete all earlier `thinking` and `redacted_thinking` blocks once, between tool rounds, and record the strip so they aren't resent.

Leaving it is not an option for a secret, injected text or personal data you must delete. That has to be removed.